**Archiving a project in Claude Cowork**

Archiving is an action on a Claude Cowork project, the workspace that groups related tasks. It removes the project's metadata from the UI, but that metadata is not removed locally. Related files or folders stored on your computer are not affected at all, so they remain as they were before the project was archived.